MCP Tasks are the one exception to tool call time limits in a Claude Managed Agents session with async tools, the beta feature (on select models) that lets the agent continue while its tools run. A call that runs as an MCP Task does not keep its time limit. Every other call does, so enabling async tools frees the agent from waiting without giving the call itself more time.